Priya runs infrastructure for a game studio where six engineers and two Claude Tag agents tend to work at the same time. She planned to run two large Claude Code self-hosted runners with `--capacity 4` each, reasoning that eight slots would cover eight people and agents.

That plan falls short. In Claude Code self-hosted environments (public beta on Team and Enterprise plans), each runner locks to one owner at a time. The `--capacity` flag controls how many of that owner's sessions run in parallel, and it doesn't spread a runner across different owners. The minimum replica count is therefore the number of users and Claude Tag agents expected to be active concurrently. For Priya's studio, that means at least eight runner replicas, however high she sets `--capacity`.